A technical writer installs his team's Claude Code plugin and finds that most of it works but one command is missing. Claude Code shows this message:

```text
commands path escapes plugin directory: ./../shared.md
```

It means one of the plugin's component paths leads outside the plugin directory or couldn't be confirmed inside it. Claude Code drops that path and loads the rest of the plugin, which explains the partial result.

The first word tells him where to look. For a path declared in `plugin.json` or in the plugin's marketplace entry, the component name, such as `commands` or `hooks`, is the field that declared the path. Output from `claude plugin` commands words the same error with the component at the end:

```text
Path escapes plugin directory: ./../shared.md (commands)
```

If he doesn't maintain the plugin, he should report the message to its author.